Whenever a command crashes, a recipe site's content-migration script catches the exception and hands Claude an empty string. Nothing in that reply separates a failure from a command that succeeded silently.

The Claude API has a field for this. With the bash tool (`bash_20250124`), the application runs the command from Claude's `tool_use` block and answers with a `tool_result` block. When the command fails or the bash session breaks, the application puts the error message in `content` and sets `is_error` to `true`, which marks the tool call as failed and tells Claude what occurred:

```json
{
  "role": "user",
  "content": [
    {
      "type": "tool_result",
      "tool_use_id": "toolu_01A09q90qw90lq917835lq9",
      "content": "Error: command did not finish within 30 seconds",
      "is_error": true
    }
  ]
}
```

The `tool_use_id` matches the `id` of the request that failed. Timeouts, missing commands and permission problems are all reported in this same shape.